**Q: If one question fails, does the Rust MCP chat client crash? Also, what's that odd `{:#}` in the print statement?**

A failed query does not stop it. In the Rust version of the Model Context Protocol (MCP) "Build an MCP client" tutorial, the interactive `chat_loop` method passes each query to `process_query`, the method that sends it to Claude and runs requested tools. An error from that call is printed, and the loop goes back to the prompt:

```rust
match self.process_query(query).await {
    Ok(response) => println!("\n{}", response),
    Err(err) => println!("\nError: {:#}", err),
}
```

The `{:#}` format prints the whole `anyhow` context chain on one line. That chain includes labels attached with `.context(...)`, such as `Anthropic request failed`, together with the underlying error they wrap.